**What does a complete "look at this picture and answer my question" call to Claude look like in Python? One message or two?**

One `user` message can hold both. With the Anthropic Python SDK, make `content` a list containing an image block and a text block, then call the Messages API as usual. Anthropic's example puts the picture first and the question second, which fits the wording "the above image":

```python
import anthropic

image_block = {
    "type": "image",
    "source": {
        "type": "url",
        "url": "https://platform.claude.com/docs/images/vision-example.jpg",
    },
}

message = anthropic.Anthropic().messages.create(
    model="claude-opus-5-6",
    max_tokens=1024,
    messages=[
        {
            "role": "user",
            "content": [
                image_block,
                {"type": "text", "text": "What is in the above image?"},
            ],
        }
    ],
)
print(message)
```

The call uses `claude-opus-5-6` with `max_tokens` set to `1024`. A `base64` image block fits in the same position.